**I'm new to oncall. If our team's notes don't settle how bad an incident is, what does Claude actually ask itself?**

The severity guidance in the checklists of the `incident-investigate` skill, part of Anthropic's claude-tag-oncall plugin, lists four questions to ask roughly in this order:

1. How broad is the user impact?
2. Is it growing?
3. Is data, money or safety at risk?
4. Is there a workaround, and is margin left?

The order is approximate, not strict. These questions are a fallback for reasoning towards a guess when the oncall memory, where the team's own severity levels are recorded, is silent, or when Claude needs to argue for a level. Where the team has defined its levels, those take precedence.